`organizationAnnouncement`, the Claude Desktop on 3P key (since 5.1231.0) for a closable organization-wide message, can be delivered in an MDM (device management) profile. Alone in the profile, or accompanied only by app-behavior keys, it keeps other settings and wins over the console's message. Update all devices before deploying it. There are two costs. A first profile blocks WSL (see `disableWslSessions`). Over a Setup configuration, it also takes Code's shell offline on macOS and Linux until Setup sets `allowedEgressHosts`.